A request to the Claude API can succeed while the model ignores some of the earlier reasoning that you sent back. One cause is the origin of a thinking block (Claude's reasoning from a previous turn): another account produced it, and that account has since lost its good standing. On Claude Opus 5.6, Opus 5.5, Opus 5, Sonnet 5.6, Sonnet 5.5, Haiku 5.5, and the Claude Fable and Claude Mythos models, the API can drop such a block without failing the call. This is the rule for blocks from an account that isn't in good standing.